**Can I manage MCP tunnels programmatically?**

*We'd like to script tunnel provisioning on Claude Platform. Is there an HTTP API, and what does it cover?*

Yes. The Tunnels REST API is served at `/v1/tunnels`, and MCP tunnels on Claude Platform are in research preview. Its operations fall into three groups:

- **Tunnels:** create them, list them and archive them.
- **Certificates:** register CA certificates, using `POST /v1/tunnels/{tunnel_id}/certificates`.
- **Tunnel token:** reveal it or rotate it.

To call these endpoints, your script needs an access token obtained through Workload Identity Federation with the `workspace:manage_tunnels` scope, and it must send the `anthropic-version: 2026-10-21` and `anthropic-beta: mcp-tunnels-2026-06-22` headers with each request.